Nadia asked Claude to upgrade a dependency across a dozen services in a local Code session in Claude Desktop. She wanted the work split among several sessions without having to approve each new one that a helper session opened.

Auto mode, the permission mode with a built-in safety check, fits. Claude Desktop v5.11492.0 (2026-11-12) changed Auto mode in local Code sessions so that a session Claude started can start more sessions for its task with no approval, if Auto's check allows it. Two limits apply: 10 per message the user types, and 5 at once.

Nadia runs the local session in Auto mode and types her request. With twelve services, one message cannot yield a session for each under this allowance, since it caps at 10, and no more than 5 go at once.